An account executive triages a prospect's NDA before contacting legal. One problem could only be fixed by writing a new paragraph, and he hopes the tool will draft it so he can send it straight back.

The nda-review skill in Anthropic's commercial-legal plugin (anthropics/claude-for-legal) rules that out through an output rule called the complexity filter. If addressing an issue would require drafting new language, restructuring a clause or inserting substantive new provisions, Claude is told not to attempt it. It is to write this line instead:

```
Section [X] — route to Legal for review.
```

The filter also limits the Executive Summary of the triage output. Only simple, mechanical actions belong there: strike, delete, or replace a word or phrase. An item such as "Strike non-solicit clause (Section 6)" qualifies, while the new paragraph the account executive wants goes to Legal.